# Decision guide: where a value belongs in a commerce agent's request

The commerce-prompt-caching skill in Anthropic's commerce-builder plugin divides a request into fixed parts (the tool list and the static system text) and a context message that is rendered once per turn. On a model before 5.5, that context text is a second system block instead. Four questions sort a value into its place.

**Does it vary per request?** A name, a cart count, a page or a clock goes in the context message. In the static block or the tool list, any of them breaks the cache hit. A request id breaks it too, and it has no alternative home: it belongs nowhere in the prompt.

**Is it one of the shared prompt fields?** In `BaseAgentConfig` (`commerce_common/config.py`), five fields render into the static text or the tool list: `brand_name`, `assistant_name`, `brand_voice`, `enable_web_search` and `close_on_presentation`. The skill calls such settings prompt bytes, and skills, presentation extensions and delegates are in the same class. Toggling a `(prompt)` field, a skill or an extension on a running deployment breaks the hit, so each toggle is a redeploy.

**Is it a choice between prompt variants?** Pick the variant per deployment. Selecting one per request breaks the hit.

**Is it outside the prompt?** Guardrail limits, memory settings and cart caps are not prompt bytes. Neither are the latency knobs `eager_tool_dispatch`, `rolling_conversation_cache` and `eager_partial_frames`. The repository's `tests/test_role_registries.py` asserts the classification for each.

One more condition has nothing to do with placement: a prefix shorter than the model's minimum cacheable length writes nothing to the cache.